During code review, Tomás notices that a teammate's downloader recognizes exactly three failure names and has no branch for anything else. The downloader fetches Claude's summaries of thousands of survey responses after a bulk run.

That handler is too narrow for the Claude API endpoint it calls, Retrieve Message Batch results (`GET /v1/messages/batches/{message_batch_id}/results`). This endpoint streams the results of a Message Batch, a group of requests, as a `.jsonl` file. It has three listed codes of its own: `claude_code_key_creator_not_member`, `cmek_key_disabled` and `organization_on_hold`. Each comes with HTTP status 400 and appears in `error.details.error_code` in the response body. Those three are not the complete set of failures, because any Claude API method, this one included, can also return the general HTTP errors. Tomás asks for a default branch that records the HTTP status and the response body whenever none of the three codes matches.